**Q: Does Claude need a separate "ls" tool to look around my project, or can the text editor tool do that?**

The text editor tool in the Claude API (`str_replace_based_edit_tool`) already handles it. Its `view` command does two jobs: given a file, it lets Claude examine the contents, and given a directory, it lists what is inside. Here is the `input` of a `tool_use` block for each case:

```json
{"command": "view", "path": "primes.py"}
```

```json
{"command": "view", "path": "src/"}
```

The command has three parameters. `command` has to be `view`, and `path` identifies the file or directory. The third, `view_range`, is optional and narrows a file read to a range of lines instead of the whole file. Your application does the actual reading or listing and sends the output back to Claude.